**Q: I use computer use in Claude Code on my Mac. Do I really have to allow the same apps over again whenever I send another prompt?**

Not on Claude Code 2.1.345 (December 10, 2026) or later. That release changed computer use on macOS so that, when you type a new prompt, Claude can again use the apps you allowed in the last 24 hours. An app you approved this morning, for example, is still available to Claude for a prompt you type this afternoon. Keep the limits in mind: the window is 24 hours, and the change was announced for macOS. Run `claude --version` if you aren't sure your install has it.